# Where the Zoom plugin's rivet-sdk skill gets its material

Anthropic's `knowledge-work-plugins` repository on GitHub includes a partner-built Zoom plugin, a Claude plugin for planning, building and debugging Zoom integrations. One of its skills, `rivet-sdk`, keeps a reference file at `partner-built/zoom-plugin/skills/rivet-sdk/references/source-map.md`. Titled "Rivet Source Map", the file records the material behind the skill in two groups: crawled documentation and external validation repositories.

The first group, headed "Crawled Docs (local raw-docs)", lists local copies of documentation under `tools/zoom-crawler/raw-docs/`. Most entries come from Zoom's Rivet JavaScript documentation on developers.zoom.us. A top-level page, `docs/rivet/javascript.md`, is followed by six topic pages in the `docs/rivet/javascript/` folder:

- `get-started.md`, on getting started
- `authorization.md`, on authorization
- `apis-events.md`, on APIs and events
- `config-options.md`, on configuration options
- `deployment.md`, on deployment
- `event-shortcuts.md`, on event shortcuts

One further entry comes from a different site. The directory `tools/zoom-crawler/raw-docs/zoom.github.io/rivet-javascript/` is labeled a TypeDoc crawl, and it is the only item in the group given as a whole folder rather than a single Markdown file.

The second group, headed "External Validation Repos", names four repositories, all under the `zoom` owner: `zoom/rivet-javascript-sample`, `zoom/isv-rivet-starter`, `zoom/Rivet-Server-Sample` and `zoom/rivet-javascript`. These entries are written as owner and repository names, whereas the crawled documents are written as local file paths.